Anthropic keeps track of who created, disabled, or deleted each of a Claude organization's API keys, and when it happened, without holding the key value. A hash is stored in place of the key, together with the name, the scopes, and a hint built from the first and last few characters. In an Enterprise Admin Console deployment of Claude Desktop, this applies to the keys created under **Organization settings > API**.